**`stop_reason == "pause_turn"` in the Messages API**

`pause_turn` is the `stop_reason` on a Messages API response whose long turn was paused. The turn can be resumed. In the Claude Cookbook's hand-written Python loop for the image zoom tool, the response content goes back into `messages` exactly as received, under the assistant role, and the next pass of the loop calls the API again so that Claude continues. No user message is added. That loop sets no limit on resumptions, so add your own cap in production.

```python
if response.stop_reason == "pause_turn":
    messages.append({"role": "assistant", "content": response.content})
    continue
```